**Q: I've built Claude Code plugins with slash commands in a `commands/` folder. I heard skills are preferred now, so does my `commands/` layout no longer work?**

It still works. According to the plugin-dev `create-plugin` command, `commands/` is a legacy format but remains an acceptable legacy alternative. For new plugins, the command says user-invoked slash commands should be created as skills instead, at this path:

```
skills/<name>/SKILL.md
```

The guidance states that both formats are loaded identically and that the only difference is file layout. When `/plugin-dev:create-plugin` plans a new plugin, skills are the preferred format for user-initiated actions as well as for specialized knowledge.